Grading rubrics for an online coding bootcamp are versioned on GitHub, and the platform engineer is hunting for the call that imports them into her agent. In Claude Managed Agents (beta), creating a session that mounts the repository does the job. The rubrics are stored as skills, meaning folders at `.claude/skills/<skill-name>/SKILL.md`, and the platform scans for them at session start. With the Python SDK, where `agent` and `environment` were created earlier:

```python
import anthropic

client = anthropic.Anthropic()

session = client.beta.sessions.create(
    agent=agent.id,
    environment_id=environment.id,
    resources=[
        {
            "type": "github_repository",
            "url": "https://github.com/org/repo",
            "mount_path": "/workspace/repo",
            "authorization_token": "ghp_your_github_token",
        },
    ],
)
```

`mount_path` is optional, and a private repository needs an `authorization_token` with access to it. The session must run in a cloud sandbox, as self-hosted sandboxes don't support GitHub repository resources. Skills load without review, so she should check `.claude/skills` first if outsiders can contribute.